Not every behavior has to be prompted into an agent when much of it is already present in the knowledge base. David-Alexandre Jost of the Epilepsy Foundation reached that conclusion after his team traced some unprogrammed behaviors back to ingested content. By his account, advice on handling a situation at school, or on getting the most from a few minutes with a neurologist, originated in the Foundation's lifestyle articles. The agent that picked up this style of guidance by itself was Sage, the Foundation's Claude-powered epilepsy assistant.